**The web-artifacts-builder skill: purpose, stack and workflow**

In Anthropic's anthropics/skills GitHub repository, a skill is a folder of instructions, scripts and resources that Claude loads dynamically to improve its performance on a specialized task. The web-artifacts-builder skill is one of these folders. It describes itself as a suite of tools for creating elaborate, multi-component HTML artifacts for claude.ai using modern frontend web technologies, namely React, Tailwind CSS and shadcn/ui. The finished artifact is an HTML file shared in the conversation for the user to view.

The skill has a deliberate scope. It is intended for complex artifacts that require state management, routing or shadcn/ui components. Simple single-file HTML or JSX artifacts fall outside that scope, and the skill's description says it is not for them.

Six technologies make up its stack: React 18, TypeScript, Vite, Parcel, Tailwind CSS and shadcn/ui. Parcel is there for bundling, the step that gathers a project's many files into a deliverable form.

Work under the skill proceeds in five steps. First, the frontend repo is initialized with `scripts/init-artifact.sh`. Second, the artifact is developed by editing the code that the script generated. Third, `scripts/bundle-artifact.sh` bundles all of the code into a single HTML file. Fourth, the artifact is displayed to the user. The fifth step, testing the artifact, is optional. Two of the five steps are therefore handled by scripts, one at the start of development and one at its end.